`agents.create()` and `agents.update()` in Claude Managed Agents (beta) check the depth of a coordinator's roster, the list of agents it may delegate to. Each call fails with a validation error if any rostered agent has `multiagent` set in its own config. The check covers both types of that field, `multiagent_20261001` and the older `coordinator`. Delegation in a multiagent session is limited to one level, and the API enforces the limit openly: it rejects the request and does not silently flatten the nested hierarchy.